Test a Telemetry Destination is a beta Organization endpoint of the Claude API. It sends one test span, named `anthropic.test`, to an organization's OpenTelemetry destination with the headers registered for it, and it reports how the destination answered. The span is sent once, with no retries. Testing leaves the destination's configuration, `state` and `delivery_health` unchanged, and a disabled destination can also be tested.

```
POST /v1/organizations/telemetry_destinations/{destination_id}/test
```